# Reference card: what Claude Sonnet 5.6 inherits from intermediate releases

Skipping several model generations means absorbing their changes together. The table shows which starting models are affected when Messages API code moves to Claude Sonnet 5.6.

| Change | Sonnet 4.6 | Sonnet 4.5 | Sonnet 4 | Haiku 4.5 |
| --- | --- | --- | --- | --- |
| More tokens for the same text | Yes | Yes | Yes | Yes |
| Higher per-image limits | Yes | Yes | Yes | Yes |
| No Priority Tier | Yes | Yes | Yes | Yes |
| Different escaping of tool arguments | | Yes | Yes | Yes |
| Trailing newlines kept in tool strings | | | Yes | |

**Tokens.** Expect roughly 30 percent more tokens from identical text, varying with content. Recheck cost estimates and the output cap: `max_tokens`, spelled `maxTokens` in the Java and PHP SDKs and `MaxTokens` in C# and Go.

**Images.** The long-edge limit goes from 1,568 to 2,576 pixels, and the visual token limit goes from 1,568 to 4,784. A 2,000×1,500 image consumes about 2.5 times the tokens. Any rescaling of point or bounding-box coordinates has to use the higher values, since the lower ones can produce wrong coordinates and no error.

**Capacity.** Priority Tier isn't supported on Claude Sonnet 5.6. Holders of a commitment need a capacity plan that doesn't count on it.

**Tool input.** The arguments that Claude Sonnet 5.6 sends in a tool call may be escaped in another way, so a standard JSON parser should read them. Code from Claude Sonnet 4 that needs an exact string match deserves a check, because values now retain trailing newlines.